A retail chain is moving its settings server for Claude Desktop on 3P to a new address. Grace, the systems administrator, has the old server return the new address in its response, hoping that every store's computer will follow. Nothing changes. She then looks in the Admin Console and finds no such setting.

Both results are expected. The keys `bootstrapEnabled` (whether to fetch at launch), `bootstrapUrl` (the HTTPS endpoint that returns the per-user JSON config overlay) and `bootstrapOidc` (the OpenID Connect provider for the sign-in) are MDM only. They can be set only in an MDM profile or the local configuration file. Claude Desktop ignores them in a bootstrap server's response, and none of the three is available in the Admin Console.

Grace puts the new `bootstrapUrl` into the device-management profile and deploys it to the stores. All three keys exist since version 1.10628.0.